**I'm writing a dispatcher that takes any file or artifact ID and picks the Compliance API call. What's the mapping?**

Record where each ID came from, because the Claude Enterprise Compliance API endpoint depends on the ID's origin and not on how the ID starts. Treat IDs as opaque strings for downloads and metadata.

| ID origin | Content | Metadata only |
| --- | --- | --- |
| `files`, or a `project_file` attachment | Download file content | Get file metadata |
| `generated_files` | Download a Claude-generated file | Get generated-file metadata |
| `version_id` from `artifacts` | Download artifact content | Get artifact metadata |
| `project_doc` attachment | Get project document content (plain text) | Get project document metadata |

The two `generated_files` endpoints accept every ID found in that array.